An office manager is willing to let an AI model work on the company's shared files, on one condition: she wants to see what is about to change before it becomes part of a file. She asks how that would look in a document, a spreadsheet and a presentation.

Claude for Google Workspace, the beta add-on for Google Docs, Sheets and Slides, shows edits for review ahead of acceptance, and the form depends on the app. In Docs, the user sees suggested edits. In Sheets, the user sees highlighted cells. In Slides, the user sees the new slides. After looking, she can accept a change or edit it, and this holds for any change Claude makes. Anthropic's wording for the arrangement is "You stay in control of what changes."